For a stargazing Q&A chat, a developer wrote a loop that scans backward through the history on each turn, hunting for the latest piece that can be saved for reuse. The loop has grown fiddly, and she would like to delete it.

Automatic prompt caching on the Claude API does that search itself. With one top-level field, the system places the breakpoint on the last cacheable block and moves it forward as the conversation grows.

```json
"cache_control": {"type": "ephemeral"}
```

If the final block is not an eligible target, the system silently walks backward to the nearest eligible one. If it finds none, it skips caching. To see what happened, she can read `cache_creation_input_tokens` and `cache_read_input_tokens` in the response's `usage` object. The field belongs on the request itself, outside any content block, and it is rejected on models or platforms without automatic caching.